# Decision guide: which Claude Desktop managed key fits the need

An administrator of a third-party (3P) Claude Desktop deployment shapes the app with managed configuration keys. This guide matches common goals to the keys that two June 2026 releases added or extended.

**To give users a Chat tab,** use `chatTabEnabled`. The Chat tab reached 3P deployments as a beta feature in v1.13576.0 (2026-06-16), and this key controls it.

**To warn people before their sign-in runs out,** use `inferenceSessionLifetimeSec`, added in v1.14271.0 (2026-06-18). Its value should be the session lifetime of your identity provider, and users then get a reminder to re-authenticate ahead of expiry.

**When workspace folders live in a different place for each person,** write the paths in `allowedWorkspaceFolders` with `~` or an environment variable such as `%APPDATA%` or `%OneDriveCommercial%`. Expansion of these arrived in v1.14271.0.

**When new tasks should begin with a particular folder at hand,** use the per-folder pre-select option in the same setting. The folder appears as a ready chip at the start of a new task. v1.14271.0 added this option and dropped the "Create workspace folder?" prompt for administrator-configured folders.

**To run inference through Bedrock Mantle,** a provider option since v1.13576.0, fill in the existing keys `inferenceBedrockRegion` and `inferenceBedrockBaseUrl`. For authentication, choose between a bearer token and a credential helper.

**If macOS users launch the app from Finder and rely on `aws sso login`,** give `inferenceBedrockAwsCliPath` the AWS CLI's absolute path. v1.13576.0 introduced the key because that login failed when the CLI was not on the default search path.